A professor who runs a housing clinic at a law school has just installed the legal-clinic plugin from Anthropic's claude-for-legal GitHub repository, and she wants it to know how her clinic works before any student touches it. The plugin's cold-start-interview skill handles this. It is a one-time setup for the supervising professor, and it covers the clinic's practice areas, its jurisdiction, its supervision style, and the upload of the clinic handbook and rules. She starts it with:

```
/legal-clinic:cold-start-interview
```

The skill accepts two arguments. She adds `--redo` when she wants to run setup again, and `--check-integrations` when she wants to re-check the clinic's integrations. Setup is done once so that students and the plugin's other skills all read from the same clinic context afterward.